**Q: Does Mid-Ohio Food Collective use Claude for anything besides writing software?**

It does. The Food Collective, Ohio's largest food bank, has a recurring research environment built on the Claude Developer Platform, and its purpose is to keep leadership current on trends. Anthropic's case study names four kinds of trends that it covers: agricultural, economic, regulatory and environmental. This use sits alongside the engineering work on FreshTrak, the Food Collective's platform for pantries and food banks, where the team relies on Claude Code, Claude Tag and Claude Design.